**`client.files.delete(file_id=file_id)` and how to survey files first**

`client.files.delete(file_id=file_id)` removes one file from the Claude Files API when called from the Anthropic Python SDK. Its argument is an ID in the style of `file_011CNha8iCJcU1wXNR6q4V8w`, the kind of value that Agent Skills responses return for created documents. For a survey beforehand, loop over `client.files.list()` and read `filename` and `created_at` on each entry.

```python
for file in client.files.list():
    print(f"{file.filename} - {file.created_at}")

client.files.delete(file_id="file_011CNha8iCJcU1wXNR6q4V8w")
```